**Where does `_request_id` live on a response?**

*Adding an ID to our logs for each Claude call. I looked for `_request_id` on the content blocks and found nothing. Using `@anthropic-ai/sdk` in TypeScript.*

Look one level up. The Anthropic TypeScript SDK puts `_request_id` only on the top-level object that a method returns, so nested objects like content blocks lack it:

```typescript
const message = await client.messages.create({
  max_tokens: 1024,
  messages: [{ role: "user", content: "Hello, Claude" }],
  model: "claude-opus-5-6"
});
console.log(message._request_id); // req_018EeWyXxfu5pfWkrYcMdjWG
```

The value is copied from the `request-id` response header, and most methods provide it, `client.messages.create()` among them. Messages built from a stream are the other exception: they don't have the property. Logging it is useful because it's the ID to include when you report a request to Anthropic.